Flask, like FastAPI, can wrap the Python code of a Claude support chatbot into an HTTP service. Either framework serves to build the API wrapper, a simple layer developed around the chatbot's function as the first step of integrating Claude into a support workflow. They are examples of suitable frameworks and not a required choice. The wrapper helps supply the API service that a real-time support chatbot deployment needs.